**Q: I want an MCP resource that returns the text of one document. How do I write it in Python, and what should happen when someone asks for an ID that doesn't exist?**

Use a templated resource, a Model Context Protocol (MCP) resource whose URI holds a parameter, and raise an error for unknown IDs. In the MCP Python SDK, with `docs` as a mapping of document IDs to text:

```python
@mcp.resource(
    "docs://documents/{doc_id}",
    mime_type="text/plain"
)
def fetch_doc(doc_id: str) -> str:
    if doc_id not in docs:
        raise ValueError(f"Doc with id {doc_id} not found")
    return docs[doc_id]
```

The SDK passes the `{doc_id}` part of the URI to `fetch_doc` as `doc_id`. A missing ID raises a `ValueError` that names it, and a known ID returns the document's contents as plain text.